**How do I tell the agent what a particular memory store is for? Is there a length cap?**

Set `resources.memory_store.instructions` on the `anthropic_beta_deployment` resource of the Anthropic Terraform provider. This String is per-attachment guidance: it tells the agent how to use that specific memory store in that attachment. The text is rendered into the memory section of the system prompt, and it is limited to 4096 characters.

```terraform
memory_store = {
  memory_store_id = "memstore_..."
  instructions    = "Record notes about each day's order report here."
}
```

The attribute is optional, so a store can also be attached with no instructions.